**Q: When somebody deletes their own account, what does the Compliance API record? I was expecting a reason field.**

The activity type is `account_deleted`, and it has no reason field. It records a user-initiated, self-service account deletion, and it adds nothing beyond the basic activity fields: `type`, `actor`, `id`, `created_at`, `organization_id` and `organization_uuid`. The `actor` object describes who performed the action, and `created_at` gives the time it occurred. Both organization fields are optional and can be null.

To list only these records from the activity feed, filter by type:

```
GET /v1/compliance/activities?activity_types[]=account_deleted
```

A page can hold fewer than `limit` activities while `has_more` is `true`, so keep paging until `has_more` is `false`.